Deciding whether something infringes is a legal opinion, one that calls for an attorney to weigh the facts, the scope of the claim or right, the law of the relevant jurisdiction and the likely defenses. On that reasoning, Claude is instructed to open every triage output with the unsoftened statement "This is a triage, not a finding of infringement or non-infringement." The instruction comes from infringement-triage, an ip-legal skill in Anthropic's claude-for-legal repository, which calls it "The loudest guardrail in the plugin."